A session that really did run on a user's machine can look, through the Claude Compliance API, identical to one that never existed. The detail and messages endpoints for these local sessions send the same 404 message, `Local session not found.`, without naming a cause. An organization that the key cannot read and activity that has aged past retention are two possible explanations for a real session. The remaining one is that zero data retention is in effect for it.